**`RefreshOnHoldError` means don't send the refresh token again**

`RefreshOnHoldError` is the exception that Anthropic's Python refresh sample for Claude Platform Linked billing (Claude Platform OAuth beta) raises when a customer's refresh token must not be sent again. Linked billing gives each linked customer an OAuth access token that bills only them, and the refresh token renews it. Code must not catch this exception in order to retry, since resending the token can end the customer's link.

```python
class RefreshOnHoldError(Exception):
    """The refresh token must not be sent again. Don't catch this to try again.

    If new_tokens is set, only the write failed: store those tokens.
    """

    new_tokens: ConnectionTokens | None = None  # the sample's token record type
```